To embed a Zoom meeting in a React Native app, a developer works with six core calls. Setup uses `initSDK(config)` and `isInitialized()`, settings go through `updateMeetingSetting(config)`, a meeting is entered with `joinMeeting(config)` or `startMeeting(config)`, and the last call is `cleanup()`. Together these make up the core APIs of the `@zoom/meetingsdk-react-native` wrapper, as listed by the Zoom plugin's `zoom-meeting-sdk-react-native` skill in Anthropic's anthropics/knowledge-work-plugins repository.